A gateway operator at a retail company tidied up outgoing responses: she removes most upstream headers and replaces error messages with her own friendly text. She now wonders whether Claude Code depended on any of it.

It does. Claude Code reads four response headers from a gateway: `content-type`, `retry-after`, `x-should-retry` and the `anthropic-ratelimit-unified-*` family. They let it notice stalled streams, choose whether and when to retry, and display usage limits. Her gateway should return a suitable `content-type`, give `retry-after` in integer seconds, and pass the other two through as the upstream sent them.

The rewritten errors need to go as well. Claude Code's capability-rejection recovery works by matching the upstream's error wording, so the gateway should forward error response bodies unmodified.